Greenhouse vents at a plant nursery are opened by a PHP function that the nursery's agent can request. The first version of the handler ran that function the instant a request came in.

That skips a required check. In Claude Managed Agents (PHP SDK, `$client->beta` namespace), the vent function is a custom tool, meaning your code runs it, and the agent's request arrives as an `agent.custom_tool_use` event. Read the event's `evaluated_permission` before doing anything else.

If the value is `ask`, the call has to be confirmed first, and the vents move only after that confirmation. If the value is `deny`, the handler does two things less than usual: it never runs the tool, and it never sends an answer for that call, so no `user.custom_tool_result` event goes back. The permission check therefore belongs at the top of the handler, ahead of the function call.